# Test plan: a wrapper library for Claude Managed Agents

These cases cover how a wrapper handles an agent's `model` object and the per-session `model` override, which replaces model settings for one session. The fixture agent is created with this value:

```json
{"id": "claude-opus-5-6", "effort": "high", "inference_geo": "us"}
```

`effort` is the effort level. `inference_geo` pins the geography serving model requests and must appear in the workspace's `allowed_inference_geos`.

| Case | Action | Expected result |
|---|---|---|
| 1 | Create the fixture agent | The response shows `effort` as `{"type": "high"}` and supplies defaults for omitted `model` fields |
| 2 | Start a session with an override containing only `id` | The session uses the model's default effort and carries no pin |
| 3 | Start a session with an override that repeats `effort` and `inference_geo` | Both values take effect for the session |
| 4 | Override with an `effort` level the model does not support | 400 error |
| 5 | Set `inference_geo` on a model without geographic inference pinning | 400 error |
| 6 | Remove `"us"` from the allowlist during a session, then send a message | The session refuses the turn, and new sessions from the agent cannot be created |

**Notes for the test author.** In case 1, a strict equality assertion between request and response fails, so the parser must accept the object form and the added defaults. The same echo occurs on updates.

Cases 2 and 3 belong together. An override swaps out the agent's entire `model` object, so the wrapper keeps the agent's effort level or pin only by copying those values into the override.

Case 6 works because the pin is rechecked on every turn. Run it in a test workspace, since other sessions pinned to `"us"` would also refuse turns.